A furniture marketplace uses Claude to check listings. The agent looks at seller photos and fetches manufacturer pages to compare specifications. The developer notices that oversized pictures and page boilerplate make up much of the input.

Two input-trimming levers on Claude Platform fit. Dynamic filtering in Claude's web fetch tool keeps boilerplate out of fetched pages. Image resizing right-sizes vision inputs. Both reduce input tokens.

The resizing lever has a measurement behind it. Anthropic ran an issue-triage agent over 20 real bug reports with screenshots, and over a longer variant with 2.6 times the tokens, on a model earlier than Claude Haiku 5.5, Sonnet 5.5, Opus 5.5 and Fable 5.2. With prompt caching already on, image resizing together with tool search (loading tool definitions only when needed) cut cost further on both runs. A marketplace that already caches its prompts therefore still has reason to test resizing its photos.